# Code review: roots support in an existing MCP client

The change under review touches a Model Context Protocol (MCP) client on protocol version `2026-07-28`. The client exposes roots, which are the directories and files it reports to servers as relevant. Roots is deprecated as of that version, so this is maintenance work ahead of migration.

The patch builds this list:

```json
[
  { "uri": "/home/user/repos/frontend", "name": "Frontend Repository" },
  { "uri": "file:///home/user/repos/backend" }
]
```

**Comment 1 (blocking).** The first entry is a bare path. A root's `uri` MUST be a `file://` URI, so change it to `file:///home/user/repos/frontend`. The second entry is valid because `name` is optional, although "Backend Repository" would display better. Listing several roots is fine.

**Comment 2 (blocking).** The capability is sent only on the first request. A client that supports roots MUST declare it on each request:

```json
{"_meta": {"io.modelcontextprotocol/clientCapabilities": {"roots": {}}}}
```

**Comment 3 (blocking).** URIs go out unchecked. Clients MUST validate every root URI to prevent path traversal and MUST expose only roots with appropriate permissions. Proper access controls and monitoring of root accessibility are also MUST-level requirements, and the patch has neither.

**Comment 4 (recommended).** Both repositories are shared without asking anyone. A client SHOULD prompt the user for consent before exposing roots, and SHOULD offer a clear interface for managing them. It SHOULD also confirm that a root is accessible before exposing it and watch for root changes afterwards.